**Q: Claude apps gateway, effective spend limits endpoint. How do I narrow it to one person or one period? I only know part of the name.**

`GET /v1/organizations/spend_limits/effective` has three filters. `q` suits your case: it's a case-insensitive substring match over the OpenID Connect (OIDC) `sub` (the stable user ID from your identity provider), the last-seen email, and the last-seen display name. `user_ids[]` filters to exact people by OIDC `sub` and can be repeated. `period[]`, also repeatable, keeps only `daily`, `weekly`, or `monthly` rows.

```
GET /v1/organizations/spend_limits/effective?q=robin&period[]=daily&period[]=monthly
```

Both `q=` and `user_ids[]=` travel in the GET query string, so any proxy or load balancer fronting the gateway captures them in its access logs. If your PII log policy is strict, scrub them there.